**The team config in Claude Code agent teams**

The team config, `~/.claude/teams/{team-name}/config.json`, is a file that Claude Code generates automatically at session startup. It stores runtime state such as session IDs and tmux pane IDs, so don't create or edit it yourself. Reusable teammate roles belong in subagent definitions instead. No project-level equivalent exists: a file like `.claude/teams/teams.json` in your project directory isn't recognized as configuration, and Claude treats it as an ordinary file. Agent teams are experimental and are enabled with `CLAUDE_CODE_EXPERIMENTAL_AGENT_TEAMS=1`.